**Ordering of `bash` calls across scripts**

`bash` calls from all the scripts of a thread go to one shell in a Claude Managed Agents cloud environment with async tools (beta). The server can therefore hold a new `bash` call until the one that is running in the thread ends, no matter which script made the running call. Calls that need your confirmation are treated differently. While such a call waits, it doesn't hold the shell, and calls made later can run ahead of it.